# What the user sees, moment by moment, in a Claude coding task

Follow one task through a coding assistant built on Claude Platform. A user asks for a broken migration script to be fixed. Each moment of the task has its own feature for keeping that user informed.

**While Claude thinks.** No tool call has been made yet, and the app wants a status line. Thinking titles are the feature for this moment.

**Between tool calls.** Claude has read one file and is about to open another. Progress updates cover this moment: short notes about the latest finding and the next step. On the Messages API, with a supported model such as `claude-opus-5-5`, set `thinking.display` to `"updates"` and send the `thinking-display-updates-2026-08-18` beta. The updates come back with text and the reasoning blocks come back empty, so each step gets a status line with no reasoning on screen.

**When the user wants to see why.** Some products have a panel for Claude's reasoning. The `"updates"` value leaves such a panel empty, so show a summary of the thinking there.

**When the user needs something to copy.** Halfway through, the user must run a specific command, and every character counts. Progress updates are the wrong channel for exact text such as code. Define a custom tool that sends a message, and let Claude call it to deliver the command.

**If the assistant runs on Managed Agents.** The between-calls setting doesn't apply there. An agent has no `thinking` field and so no display setting, which exists only on the Messages API. Session events are how an app follows a Managed Agents agent's progress.